**Resuming a web search turn that stopped early**

When Claude's work with the `web_search` tool is interrupted because the turn ran long, the developer can pick it up again with another Messages API request. That request must do two things: carry the paused response's content as an assistant message, and keep the same `tools` list that was sent before, including the web search entry. Claude carries on once it receives them. The signal that calls for this procedure is a response whose `stop_reason` is `pause_turn`.